An onboarding wizard for a log-forwarding product shows every customer the same sentence: "Ask your administrator to turn on event access." Customers keep forwarding it to people who can't do that, so the developer adds a question about account type and a tailored message.

The product reads from Anthropic's Compliance API, and the person who enables it depends on how the organization is set up:

| Setup | Who enables the Compliance API |
| --- | --- |
| Centralized Management | A parent organization owner |
| Eligible standalone Claude Console organization (no parent organization) | An organization admin |
| Claude Enterprise | The primary owner, for every linked organization at once |

The wizard keeps the word "eligible" in the standalone message. It also needs a fallback branch for other organizations, including those with Enterprise Frontier Safeguards, which these rows don't cover; it points them to Anthropic's Compliance API setup guidance.